**Q: After porting our research agent from Claude Haiku 4.5 to Claude Haiku 5.5, what's the proper way to give it a budget for a long tool-calling run? Does it pick that up by itself?**

Don't count on context awareness tags for this. Claude Haiku 4.5 had those tags injected, and Claude Haiku 5.5 doesn't, so any part of your design that assumed their presence needs another look. When you want Claude Haiku 5.5 to work against an explicit budget during an agentic loop (the repeated cycle of model turns and tool calls that your agent runs), the feature to use on the Claude API is task budgets. Task budgets are in beta. You supply the budget yourself through that feature.